**Our board is used to a certain format. How do I keep a Claude Cowork deck consistent with what they saw last time?**

Drop the previous quarter's board deck in with the local files that Claude can access through Claude Desktop. Claude Cowork picks up the structure your board has already seen, and it keeps the metrics comparable quarter over quarter.

This file is optional context, so the workflow runs without it. The required pieces are Claude Desktop with local file access, at least one connected source (Slack, Google Drive or email), and Claude in Chrome if you want live dashboards checked. The earlier deck is what adds continuity and comparison.